**Untangling a misconception or repeating the right answer**

Stating the correct fact is different from getting at the reason people are confused. An AI assistant might do either when it is handed a popular misconception. Take one from a field where you have real expertise, such as your industry's licensing requirements, give it to Claude or whichever assistant you use, and see which of the two responses comes back. This short trial serves as a reasoning check.